A backend developer moved from the terminal to the desktop app and thinks his configuration is broken. A question from Claude sat unanswered over lunch without timing out, and approving a plan no longer offered to clear the context. He's about to strip those entries from his settings.

Nothing is broken. In a local session of Claude Desktop, the Code tab replaces Claude Code's terminal interface, so some settings keys act differently or show no effect. Examples:

* `askUserQuestionTimeout`: the timeout doesn't apply, so Claude's question stays open for a user to answer.
* `showClearContextOnPlanAccept`: no clear-context option appears when approving a plan.
* `awaySummaryEnabled`: the key has no effect.

These are among several keys affected. All of them still apply in the terminal, so he can leave them set and keep using both interfaces.